# Worked example: one `roll_dice` result, two readers

Claude's JavaScript quickstart MCP server has a `roll_dice` tool. After an MCP App (interactive UI rendered inside a Claude conversation) is added, the tool's handler in `server.mjs` returns two things:

```js
return {
  content: [{ type: 'text', text: `Rolled ${count}d${sides}: [${rolls.join(', ')}] total=${total}` }],
  structuredContent: { sides, count, rolls, total },
};
```

A server process started before this edit hasn't picked it up. Stop it with `Ctrl+C`, run `node server.mjs` from the `mcp-quickstart` folder, and confirm that it prints `quickstart-server listening on http://localhost:3000/mcp`.

Now roll four six-sided dice with a `tools/call` request:

```bash
curl -sS -X POST http://localhost:3000/mcp \
  -H 'Content-Type: application/json' \
  -H 'Accept: application/json, text/event-stream' \
  -d '{"jsonrpc":"2.0","id":5,"method":"tools/call","params":{"name":"roll_dice","arguments":{"sides":6,"count":4}}}'
```

The rolls are random, and one run gives:

```text
data: {"result":{"content":[{"type":"text","text":"Rolled 4d6: [1, 3, 1, 2] total=7"}],"structuredContent":{"sides":6,"count":4,"rolls":[1,3,1,2],"total":7}},"jsonrpc":"2.0","id":5}
```

Both parts arrive in one result. The `content` block is a readable sentence, and the `structuredContent` object supplies the numbers from which the UI draws each die and the total.

Next, try the same server from Claude Code. It still appears as connected in `claude mcp list` under the name `quickstart`, and a `claude -p` prompt asking for a roll calls the tool and reports the outcome. Claude Code acts as a text-only client here, so no dice are drawn.

The `stream-json` output reveals one change. Because the tool returns `structuredContent`, Claude's `tool_result` in Claude Code is that JSON object as a string rather than the `content` sentence. Three twenty-sided dice produce something like `{"sides":20,"count":3,"rolls":[7,11,12],"total":30}`.